**A 400 on a draining bucket may have started an irreversible removal**

An error response does not always mean that nothing happened. In the Claude API's External Storage beta, which covers buckets registered from an organization's own cloud account, this request can return a 400 on `draining` storage and still have begun a removal that can't be undone:

```
DELETE /v1/organizations/external_storage/{external_storage_id}
```

Such a removal is finished by sending the delete once more at a later time. To learn whether one has begun, get the storage and see whether `status.removal_started` is true.